**Keyed lookups in place of typed input for C# tools**

Go handlers get a struct and Java lambdas get a parsed object, but the documented C# pattern for Claude's tool runner (the beta SDK helper that automates tool calls) works with keys. Code indexes `toolUse.Input` by parameter name, then calls `.GetString()` for text or `.GetDouble()` for a number. The answer is a string returned inside `Task.FromResult<BetaToolResultBlockParamContent>(...)`. All of this goes in the delegate assigned to `Run` on a `BetaRunnableTool`.

```csharp
Run = (toolUse, _) =>
{
    var location = toolUse.Input["location"].GetString();
    return Task.FromResult<BetaToolResultBlockParamContent>(
        $"Weather in {location}: 20°C, sunny"
    );
},
```